Removing a project from claude.ai through code, or reading one of its attachments, is possible for Claude Enterprise organizations. The same set of endpoints reads chat content and files, and deletes chats and files on demand. What gates these operations is the credential: they require a Compliance Access Key with the relevant scope, passed in the `x-api-key` header. The endpoints belong to Anthropic's Compliance API.